While drawing an architecture diagram for new hires, Sofia, a platform engineer, gets stuck on one arrow. Claude fetches errors from Sentry for the team's threads, so the token must be attached to the requests somewhere. She has sketched it inside Claude's sandbox and wants to confirm that placement.

The sketch needs a correction. With Claude Tag's Sentry connector, the credential is added by a component called the Agent Proxy, which injects it at the network boundary, outside the sandbox. On her diagram, the point where the Sentry token is added belongs at that boundary.

The credential being injected is the one entered in the connect form's **Claude's auth token** field. It is Claude's own credential rather than a person's, preferably a Sentry internal-integration token scoped to the projects Claude should read.